Properties unknown to a response struct remain readable after the Anthropic Go SDK decodes a Claude API response. Suppose the JSON contains `my_unexpected_field`, perhaps from an API feature the SDK doesn't cover yet, and the struct `res` has no field for it. Its raw JSON is still available by key, through the struct's `JSON` metadata, in the map named `ExtraFields`.

```go
body := res.JSON.ExtraFields["my_unexpected_field"].Raw()
fmt.Println(body)
```